**The `scripts/` directory of a skill**

`scripts/` is the optional directory in a Claude skill that holds executable code, such as Python or Bash. The skill-creator guide, kept in the plugin-dev plugin of the anthropics/claude-plugins-official repository, gives two conditions for including it: the same code is being rewritten repeatedly, or deterministic reliability is needed. Its example is a script for PDF rotation tasks:

```
scripts/rotate_pdf.py
```